To estimate a bill, start from $2 for each million input tokens and $10 for each million output tokens, the base rates of Claude Sonnet 5.5. Running the work through the Batch API halves both. With prompt caching, writing a million tokens costs $2.50 for the 5-minute cache or $4 for the 1-hour cache, and reading a million cached tokens costs $0.10 on Claude Sonnet 5.5. Other Claude models have their own cache read prices.